Ten services appear in Anthropic's list of MCP connectors that Claude admins can provision through an identity provider: Asana, Atlassian, Canva, Datadog, Figma, Granola, Linear, Notion, Slack, and Supabase. The list comes from the Claude changelog, where it describes what is supported by enterprise-managed authorization, the feature for authorizing connectors centrally.